**I'm brand new to Claude Code and keep seeing people mention "CLAUDE.md". What is that, and who writes it?**

You write it. A CLAUDE.md file is a markdown file, written in plain text, that holds instructions and rules for Claude Code. Typical contents are coding standards, workflows and a description of the project's architecture. Such a file can apply to a single project, to you as a user, or to an entire organization, and Claude reads it at the start of every session. Reach for CLAUDE.md whenever you want to guide Claude's behavior deliberately. It differs from auto memory, the other way Claude Code retains knowledge between sessions, in which Claude writes the notes itself. Claude treats CLAUDE.md as context and not as enforced configuration, so specific, concise instructions work best.